A friend clicks your sign-in button before the app is published and gets a notice that it's in testing. Their Claude account isn't among the test users that you entered in the Claude Console, so sign-in doesn't go through. Should they return to your app from there, your Sign in with Claude (beta) code has an error to handle, and its value is `access_denied`.